**Role assignments and vault network rules in Azure CMEK verification**

A role assignment in Azure can take a few minutes to come into effect when it is new. Verification of a customer-managed encryption key (CMEK) in Azure Key Vault may fail during that window, and the answer is to wait and try again. The vault's network rules are a second possible cause, since they can block Anthropic. Check those rules against the vault settings Anthropic needs.